**Q: We're split across both flavors of Claude Models on Google Cloud, one Anthropic managed and one Google managed. Does only one of them get fast mode for Claude Fable 5.2?**

Both do. Fast mode for Claude Fable 5.2 is available in Messages API requests on Claude Models on Google Cloud (Anthropic managed) and on Claude Models on Google Cloud (Google managed). Two other platforms offer it as well: the Claude API and Claude in Microsoft Foundry.

Foundry has extra conditions, which matter if you add it later. There, fast mode is available for deployments hosted on Anthropic, and it has a model ID of its own, `claude-fable-5-2-fast`.